# Worked Example: Tracing What Claude Knows About a User in Claude Desktop on 3P

Dana uses the Claude tab of Claude Desktop on third-party (3P), version 20.10192.0, on Linux. She wants to see which files hold her instructions, Claude's notes, and her past conversations. All of them are under `~/.config/Claude-3p/local-agent-mode-sessions/`.

**Her own instructions.** Dana typed a few lines under **Instructions for Claude** and told the app what name Claude should use for her. The instructions are in `cowork_account_settings.json`, next to user-level preferences such as her locale and the memory toggle. The name is in that file as well, because her version is 20.3155.0 or later. For the same reason, the profile photo she picked under **Settings > Account** is in `cowork_profile_photos.json`.

**General memory.** In `local-agent-mode-sessions/.../memory/` she finds an instructions file named `CLAUDE.md` and a nested `memory/` folder. The Markdown notes in the nested folder are written by Claude and cover her preferences, projects, and feedback.

**Project memory.** Dana has a project for a product launch. Its notes are Markdown files in `local-agent-mode-sessions/.../spaces/<projectId>/memory/`, and her Claude tab sessions in that project read and update them. Since she runs 20.10192.0, a session she starts outside the launch project can by default read those notes too.

**Conversation history.** Every session appears as a `local_<uuid>.json` file with its own working directory. What scopes this history is the organization ID together with the device identifier from the `ant-did` file. The account signed in to the app doesn't determine it.